**Your overrides decide which actions are disabled**

Suppose a backend can navigate and take screenshots but can't run JavaScript. In the beta browser toolset of Anthropic's Python and TypeScript SDKs, the driver overrides `navigate` and `screenshot` and leaves `javascript_exec` alone. Anything left unimplemented goes to the Claude API marked disabled. One caveat applies: a class that overrides `execute` changes which members are sent as disabled. All these overrides belong in a subclass of the abstract base class `BetaAbstractBrowserToolset20260801`.